Before writing any application code, a cloud administrator named Wen wants to save one test note to a memory store on Amazon Bedrock from her terminal. She has AWS credentials in her shell and is unsure how to authenticate the call.

The Claude API's beta Create a Memory endpoint on Amazon Bedrock can be called with curl, signing the request with AWS SigV4 and AWS credentials:

```bash
curl https://bedrock.$AWS_REGION.amazonaws.com/anthropic/v1/memory_stores/$MEMORY_STORE_ID/memories \
    -H 'Content-Type: application/json' \
    -H 'anthropic-version: 2026-10-21' \
    -H 'anthropic-beta: managed-agents-2026-04-01' \
    --aws-sigv4 "aws:amz:$AWS_REGION:bedrock" \
    --user "$AWS_ACCESS_KEY_ID:$AWS_SECRET_ACCESS_KEY" \
    -H "x-amz-security-token: $AWS_SESSION_TOKEN" \
    -d '{"content": "content", "path": "/P"}'
```

`--aws-sigv4` names the region and `bedrock`, `--user` carries the access key ID and secret access key, and the session token goes in `x-amz-security-token`. Wen sets `MEMORY_STORE_ID` to her `memstore_...` ID, and the call creates a memory, a text document at path `/P`.